Up to 10 points of improvement in outcome task success, with the biggest gains on the hardest problems: that was the result Anthropic reported on April 8, 2026 from internal testing around structured file generation. The baseline for the comparison was a standard prompting loop. The product that outperformed it was Claude Managed Agents, Anthropic's suite of APIs for building and deploying cloud-hosted agents.